Two years for an ordinary violation and three for a willful one: those are the FLSA limitation periods under 29 U.S.C. §255(a) as Anthropic's wage-hour-qa skill (claude-for-legal, employment-legal plugin) records them. They set how far back a back-pay calculation reaches. The skill has Claude name the lookback it uses and run the numbers at both the 2-year and 3-year ends, except where the user has already settled whether the violation was willful.